**Which Lens Answers Your Question? A Decision Guide**

AI Fluency for Creative Work, a Claude Academy course, equips learners with two lenses for analyzing a creative practice, the Value Lens and the Production Lens. After both have been covered, the course moves on to the 4D Framework. This guide helps with choosing between the two lenses.

**You are asking what the work costs, or how a tool changes that cost.** Use the Production Lens. It consists of Production Constraints, meaning the baseline costs of making the work, and Technological Complexity, meaning the way technology acts on those costs.

**You adopted an AI tool and still feel busy.** Stay with the Production Lens. The course explains that AI relocates effort from execution to direction. Directing well requires that you know what you want and can recognize quality when you see it, so look for your effort there.

**You can now produce output cheaply and wonder what sets your work apart.** Turn to the Value Lens. The course teaches that its dimensions gain importance as production constraints drop. Once baseline output is cheap, the differentiator becomes what the work is for and what makes it specific.

**You are doing all of the above on one project.** Apply both lenses, because they are linked. The Production Lens shows how far your constraints have fallen and where your effort has moved. The further they fall, the more weight the Value Lens carries in distinguishing the work.